# Troubleshooting: responses through a Claude apps gateway start slowly or hang

**Symptom.** Developers signed in through a Claude apps gateway report that responses take a long time to begin or seem stuck. Some requests may end in a 502.

**Possible cause.** A replica (one running copy of the gateway) has reached its limit on concurrent upstream requests. The default allows 256 requests in flight to upstreams per replica, and a streaming response occupies its slot until the stream finishes. Anything arriving while all slots are taken is held inside the gateway until one frees up, which the developer experiences as the delay.

**Why a 502 can appear.** On an upstream configured with `provider: anthropic`, the wait is bounded by `timeouts.upstream_ttfb_ms`. A request that waits longer abandons that upstream, and if no later upstream serves it, the request fails with a 502.

**Confirm it.** Search the gateway's operational log for two strings:

- `upstream requests:` appears in a startup line and shows the limit that is in effect.
- `client requests are open` appears in a warning while a replica has more requests open than its limit. A replica writes it no more than once a minute.

**Fix.** Either add replicas or raise the limit on each one. For the second option, set `BUN_CONFIG_MAX_HTTP_REQUESTS` on the gateway container to a whole number between 1 and 65535, for example:

```bash
BUN_CONFIG_MAX_HTTP_REQUESTS=512
```

Restart the container afterwards, then read the `upstream requests:` line to see the limit now in effect. Watch memory after the change, since each open request holds memory in the gateway process.